AI Fluency for Scientists, the beta Claude Academy course for life scientists, is divided into short lessons. Every lesson takes between 2 and 7 minutes. Most of them are hands-on exercises that the learner carries out in Claude, so much of the course time is spent practicing with the product.